**Watching queue time and secret expiry on Claude Code self-hosted runners**

People who operate Claude Code self-hosted runners gained new signals on December 11, 2026, in version 2.1.346. To avoid being surprised by an expiring environment secret, they can watch for a daily log warning that starts when 30 days remain, or read the metric that gives the expiry time. To measure how long sessions waited before a runner was available, they can look in each runner's `/metrics` for `claude_code_self_hosted_runner_session_queue_wait_seconds`.